Claude does more when it can work directly in the tools a person already uses, and the person decides what permissions and access it gets. In Claude Cowork this link to a tool is called a connector, and each tool needs its own. A designer who wants Claude to use both Figma and Miro during a competitor audit would therefore add two connectors.